**Dual-era MCP server serving a modern client**

A dual-era Model Context Protocol (MCP) server supports both modern versions (`2026-07-28` and later, with per-request `_meta`) and legacy versions (`2025-11-25` and earlier, with an `initialize` handshake). A modern client works with it. Calling `server/discover` is optional for that client. If the versions do not match, the server returns `UnsupportedProtocolVersionError` and the client retries with a mutually supported version. The server then serves the client statelessly according to that version.